Polling the Compliance API's Activity Feed on a schedule requires budgeting the aggregate request rate below the shared limit of 600 requests per minute for each parent organization. Aggregate means all keys, all linked organizations, and all concurrent workers added together. For a standalone Claude Console organization, the 600-request budget applies to the organization itself and is shared across its Admin API keys. Watch the `anthropic-ratelimit-requests-remaining` header, which gives the budget left in the current window, and slow down before it runs out.